The "[Retiring] Intuit QuickBooks" connector for Claude lists six accounting tools, each carrying the `qbo_accounting_` prefix:

- `qbo_accounting_get_balance_sheet`
- `qbo_accounting_get_ar_aging_summary`
- `qbo_accounting_get_ar_aging_detail`
- `qbo_accounting_get_sales_by_customer_summary`
- `qbo_accounting_get_sales_by_product_summary`
- `qbo_accounting_get_product_service_list`

In every one of the six, the prefix is followed by `get`, and words are separated by underscores. The connector will stop working in January 2027.